**Lab exercise: measuring effort levels before launch**

*Goal.* Choose an effort level for a ticket-summarizing service on Claude Sonnet 4.6. Effort, which trades thoroughness against token use, is always on in the Claude Messages API. It is set through `output_config.effort`, and omitting it leaves the model's default in force, which is `high` on Claude Sonnet 4.6.

*Procedure.* Run the same input at several levels with the Python SDK:

```python
import anthropic

client = anthropic.Anthropic()

for level in ["low", "medium", "high"]:
    response = client.messages.create(
        model="claude-sonnet-4-6",
        max_tokens=4096,
        messages=[{"role": "user", "content": "Summarize this ticket: the export button does nothing after login."}],
        output_config={"effort": level},
    )
    for block in response.content:
        if block.type == "text":
            print(level, block.text)
```

Repeat with real tickets. The impact of a level varies by task type, so results from the actual use case should be in hand before deployment.

*What to expect.* Short summaries are simple and speed-sensitive, the kind of work where `low` can cut response times and costs significantly. Agentic coding and complex reasoning gain from higher levels, so a bug-fixing feature needs its own test.

*Shipping the result.* Put the chosen level in the request even when it equals the default, since defaults differ by model and the right starting point depends on both model and workload. If the service later runs long sessions that rely on prompt caching, and the model in use does not support per-message effort (a level change made with a `system` message), select the level when the session opens and leave the top-level value unchanged.